An IT administrator is preparing a machine where documents will be styled in Anthropic's look, and he wonders whether he must add special typefaces first. With the brand-guidelines skill from the GitHub repository anthropics/skills, which applies Anthropic's brand colors and typography, no font installation is required, because it works with the fonts already on the system. When Poppins and Lora are installed, the skill uses them, Poppins for headings and Lora for body text. When they are missing, it automatically falls back to Arial for headings and Georgia for body text, which preserves readability. The skill does recommend pre-installing Poppins and Lora in the environment for best results. The administrator can skip the step and accept Arial and Georgia, or install the two fonts to get the brand typefaces.